# Reference: where request headers go in Claude's Add custom connector dialog

A request header is a fixed value that Claude attaches to every request it sends to a remote MCP (Model Context Protocol) server added as a custom connector. If the server authenticates with an API key, a bearer token or another fixed credential instead of OAuth, that credential goes in as a request header. Claude stores each value securely and doesn't display it again once you save. The feature is available on Free, Pro, Max, Ultra, Team and Enterprise plans.

The **Add custom connector** dialog comes in more than one form, and setting names vary between them. In each form you supply the server URL, which is the HTTPS address that accepts MCP requests (for example `https://mcp.example.com/mcp`). To locate the header fields, look at how the dialog asks you to choose a sign-in.

| The dialog shows | For a key | For other headers |
| - | - | - |
| A Sign-in method menu | Choose **API key**, enter the key, and pick the header under **Send as** | **Add extra header** under **Other options** |
| Sign-in or Authentication choices, **API key** chosen | Enter the key and choose the header Claude sends it in | **Additional headers** |
| Sign-in or Authentication choices, another option chosen | **Request headers** | **Request headers** |

Two details apply to the dialog with Sign-in or Authentication choices. When neither **Additional headers** nor **Request headers** is visible, open **Advanced**. When **API key** is among the choices, selecting **No sign-in** hides the headers.